Testing a computer-use tool without involving the model raises a practical problem: the target window needs focus when the action fires. Anthropic's computer-use-best-practices quickstart (claude-quickstarts repository) handles this with a countdown delay on a page for manual tool runs. The forms on that page are built automatically from each tool's `input_schema`, and after Run is pressed the returned JSON and any screenshot show up in a result pane. The page is called the tool panel and is served at http://127.0.0.1:8000 by:

```bash
python -m uvicorn dev_ui.tool_panel.server:app --reload
```